To get Anthropic's approval for Claude requests sent through a vendor's product, a company first connects its organization to its user profile at that vendor. The applicant opens the vendor's link to the Verification Portal and signs in to the company's organization, or creates one with **Company or organization** selected if none exists. The **Link profile** button makes the connection. Next, the applicant starts the application from the beta program **Enterprise Frontier Safeguards** in the portal's program list. Should the form ask about the way of applying, the matching answer is **From a platform's link**.